**From work item to running worker: the dispatcher in the openshell-policy quickstart**

Anthropic's claude-quickstarts repository includes `managed-agents/self-hosted-sandboxes/openshell-policy`, a reference that runs the tools of Claude Managed Agents sessions in NVIDIA OpenShell sandboxes. It limits each kind of agent with a ceiling, a signed file stating the most network access that any of its sessions may ever hold.

The dispatcher is the host process that serves sessions. `make dispatcher` runs `start.sh`, which starts the poller and `on-work.sh` from the sibling `../openshell` demo and sets `ON_WORK_HOOK=dispatcher/hook.sh`.

That hook has four steps:

1. `admit` takes the profile from the operator's map, reads the agent with the session's token and checks it against the profile. A session that has been stopped is refused.
2. `policy` supplies a starting policy that is proved to sit inside the signed ceiling.
3. `verify` proves the live policy of the sandbox, whether it is new or already exists.
4. `start` makes one last check for a stop.

A profile describes one kind of agent and lives in `policy/profiles/<p>/`. It contains `ceiling.yaml`, which a person owns and signs, `policy.yaml` with the starting grants, and `task.md`. The public keys trusted to sign ceilings are listed in `policy/signers.yaml`. What every sandbox needs is in `policy/base.yaml`, which matches `../openshell/policy.yaml` with placeholders for the API's host and port, and a test holds the two files to the same grants.

Admission also handles tools that no sandbox policy can reach. MCP servers, web search and web fetch run on Anthropic's side, where neither the ceiling nor the operator's firewall limits them. A session with any of them is refused unless its profile accepts them. The check happens when a work item arrives and looks at the agent as the API reports it.